Everything a marketplace company's attorney knows about reviewing launches lives in his head, and a junior lawyer joins next month. He has no written process to hand over, so he had nothing to upload when setting up the product-legal plugin from Anthropic's claude-for-legal repository.

The plugin's setup skill, cold-start-interview, covers that case. If the user did not upload a framework or past reviews, it tells Claude to make an offer at the end of Part 2, the part about the review process: "Want me to write this up as a standalone launch review framework you can share and maintain?" The write-up would hold the content just captured in the interview, namely his categories, his risk calibration and his house format, in a form he can circulate or hand to a new hire. It is an offer, and it applies only when no framework or past reviews were uploaded.